# Preflight Checklist Before Enabling an `ant apply` Workflow on GitHub

Four things should be settled before GitHub Actions starts running `ant apply` (`ant` CLI 1.30.0 or later), the command that syncs Claude API resources with files in a repository.

**1. Git already tracks `claude-lock.json`.** This lockfile maps each file to its resource ID and records the organization and workspace. Run the first `ant apply` on your own machine and commit the result. The workflow's last step commits changes only to a lockfile that Git tracks:

```bash
git diff --quiet claude-lock.json && exit 0
git config user.name "github-actions[bot]"
git config user.email "github-actions[bot]@users.noreply.github.com"
git commit -am "Update claude-lock.json [skip ci]"
git pull --rebase
git push
```

The first line leaves early when nothing changed. The rebase is there because `main` can move while the apply runs, and a plain push would then be rejected.

**2. The workflow is allowed to push.** Rules that block direct pushes to the default branch also block the lockfile commit. Put a GitHub App on the ruleset's bypass list, then set `token` in the `actions/checkout` step to that app's installation token.

**3. The CI identity reaches the right place.** Use Workload Identity Federation, in which the job exchanges an identity token, rather than a stored API key. Open `claude-lock.json` and confirm that the identity reaches the organization and workspace listed there. Credentials that resolve anywhere else are refused by `ant apply`.

**4. The federation rule matches the job.** Enable the rule for one workspace, the one in the lockfile, so that the token exchange needs no workspace ID. If the job sets `environment: agents-prod`, the `sub` claim of its token is `repo:<owner>/<repo>:environment:agents-prod`, and the rule's `subject_prefix` has to match that string.